An expense-reimbursement helper has to put a receipt image on an employer's web form. Its developer wrote a fragile script that waits for the system's file picker and types a filename into it, and the script breaks often.

With the browser use tool on the Claude API (`browser_toolset_20260801`), the optional `file_upload` member skips the picker. It sets files directly on the page's `<input type="file">` element, which is more reliable than driving a native chooser. It is off by default and is turned on with `"configs": {"file_upload": {"enabled": true}}`.

The application runs the call, so the safeguards are its job. Before enabling the member, its executor must resolve each path, following symlinks and `..` segments, and refuse anything that ends up outside a dedicated, allowlisted upload directory. That directory should hold only the files meant for this task, here the receipts being submitted.